**`disableAgentView` in Claude Code**

`disableAgentView` is a Boolean Claude Code setting that turns off background agents and agent view. Set to `true`, it disables `claude agents`, `--bg`, `/background`, and the on-demand supervisor. Set to `false` or left unset, which is the default, it leaves agent view available. The key can go in user, project, local, or managed settings, and placing it in managed settings enforces it for an organization.

```json
{
  "disableAgentView": true
}
```